**I have file creation turned on and an SVG artifact Claude made for me came out oddly. Where am I supposed to report that kind of thing?**

Report it from the chat itself, using the thumbs up/down functionality that is available when you are chatting with Claude. That is the channel for both issues and general feedback about artifacts created while file creation is on, whether the artifact is an SVG, a mermaid diagram, a markdown document, or an HTML or React app.

Some visual change is expected: with code execution and file creation enabled, Claude builds artifacts in its computing environment, so the experience may look slightly different than you're used to. Thumbs up/down accepts feedback on those differences as well as on outright problems.